Keepers at a public aquarium ask an agent to summarize tank logs, and the wall display sometimes starts mid-answer. The developer's Ruby code sends the question, writes a database row, and only then connects to listen. Retrying the connection does not bring the opening back on the stream.

In Claude Managed Agents, a session's stream only delivers events that occur after it opens. Anything that happens between sending the `user.message` and connecting can be missed. The fix is the stream-first pattern: open the stream, then send.

```ruby
stream = client.beta.sessions.events.stream_events(session.id)

client.beta.sessions.events.send_(
  session.id,
  events: [{
    type: "user.message",
    content: [{type: "text", text: "Summarize today's tank logs"}]
  }]
)
```

The code then reads with `stream.each`, where `event.type` is a Symbol such as `:"agent.message"`. For a reconnect mid-session, past events come from `client.beta.sessions.events.list(session.id)`.